**Which inputs Claude API citations support**

Citations, the Claude API feature that adds quotes and their locations to Claude's answers, are not limited to plain-text documents. They also work for PDFs and for files that were uploaded with the Files API. Search result blocks support them as well; these blocks carry the results of a search that your own app runs. One limit applies to PDFs: Claude cites only text, so a scanned PDF that contains no text can't be cited.